A communications officer at a regional hospital network looks after a large collection of online training videos, a few embedded players and an occasional live broadcast. She already uses Claude for her writing and wonders whether she can handle the video work from the same place.

If her videos are hosted on Brightcove, she can. The Claude marketplace lists a Brightcove plugin with the summary "Manage Brightcove videos, players, live streams, analytics and more from Claude." The listing describes Brightcove as "a leading video platform for hosting, managing, and delivering video."

The listing has an "Add to Claude" button. The plugin works through the Brightcove MCP server, which connects Claude to her Brightcove account. She needs an MCP client that supports remote servers with OAuth, and her Brightcove account must have the MCP server enabled.